**Q: What signature does a hook function need in the Python Agent SDK?**

It takes three arguments and returns an awaitable, as the `HookCallback` type in `claude-agent-sdk` defines:

```python
HookCallback = Callable[[HookInput, str | None, HookContext], Awaitable[HookJSONOutput]]
```

The first argument, `input`, is the strongly typed hook input, whose actual type depends on its `hook_event_name` field. The second, `tool_use_id`, is an optional tool use identifier for tool-related hooks, so it can be `None`. The third, `context`, is a `HookContext` with additional information. The awaited result is a `HookJSONOutput`, and an `async def` function fits this shape:

```python
async def my_hook(
    input: HookInput, tool_use_id: str | None, context: HookContext
) -> HookJSONOutput:
    ...
```